**What does `needs-auth` mean next to my MCP server?**

*First week with the Claude Agent SDK. I added a hosted MCP server by URL, the status says `needs-auth`, and my agent never uses its tools. What am I supposed to do?*

That status tells you the server asked for authorization and Claude Code found no sign-in it can use for it. The agent run carries on without the server's tools, which is why you never see them called.

There are two fixes. One is to pass a token in the `headers` field of the server's configuration, such as an `Authorization` header with a `Bearer` token. The other is to sign in to the server from an interactive Claude Code session on the same machine before you start the run. The SDK won't open a browser to sign you in.